Ten Claude users were picked every day from May 27 to June 4 to receive four months of the Max plan. Selection was random, so a participant with many referral entries had better odds but no assured win. Although the picks were daily, the email notifications to winners went out after the contest period ended. These daily drawings made up the Claude 4 Invite Contest.